**Correction memo: our construction-industry assistant is a promptable offering**

To: product and engineering

Our planning notes called the assistant, which runs on Claude Platform, non-promptable. That was wrong, and this memo explains why. Claude Platform sorts offerings into promptable and non-promptable by what end customers (here, the contractors who use our product) can do.

**What we assumed.** The assistant covers only construction and works over each customer's company documents, so we treated it as restricted.

**What applies.** Contractors ask in their own words and receive Claude's answers as written. An assistant that behaves this way is promptable even when it serves one profession, covers one field, or sees only the customer's company documents.

**What non-promptable would take.** A domain or company-data assistant qualifies only when it does all of the following:

1. It answers solely from sources that we control.
2. It checks every reply against those sources.
3. It declines all other requests.

Meeting two of the three is not enough.

**A pattern to study.** The typical airline support assistant takes freely worded questions and still counts as non-promptable, for the reason of limited output. Its answers are drawn only from the airline's flight data, its policies, and the traveler's bookings. Each answer is checked against those sources before it is displayed, and other requests are turned down.

**The help-center bot.** We are reviewing our support assistant as well. It is non-promptable if it answers only from our help content and declines everything else. If a contractor can also have it write an essay or some code, it is promptable.